**Freezing a finished session for later reading**

When a project wraps up, its Claude Managed Agents (beta) session may be worth keeping as a record while accepting nothing further. Deleting would erase the events, so the right operation is archiving. The agent must not be executing: a `running` session needs a lone `user.interrupt` event and has to reach `idle` first. Any open workflow runs should have ended beforehand too. The Python SDK call is:

```python
client.beta.sessions.archive(session.id)
```